`?scope_id=<session_id>` is the REST query form of the filter that limits a Files API list to one Claude Managed Agents (beta) session, and SDK calls pass the same thing as `scope_id`. The filter requires the `managed-agents-2026-04-01` beta header. Raw HTTP requests send `anthropic-beta: managed-agents-2026-04-01`. In the SDK, `client.beta.files` does not add the header, so the TypeScript call names it in `betas`:

```ts
client.beta.files.list({
  scope_id: session.id,
  betas: ["managed-agents-2026-04-01"],
})
```